**Q: When I use `/rewind` in Claude Code to jump back to a prompt from before I resumed the session, what happens to my permission mode?**

It stays as it is, with one exception. Claude Code 2.1.354, dated December 21, 2026, changed `/rewind` to keep the current permission mode when you pick a prompt from before a resume or from before a `/branch`.

The exception is plan mode. If the prompt you pick was a plan mode prompt, rewinding to it still turns plan mode on. So after resuming a conversation and rewinding to an earlier ordinary prompt, you remain in whatever mode you were using, while rewinding to a planning prompt puts you in plan mode.